After calling off a batch of product-description requests midway, a developer may wonder whether any descriptions survived. They might have. With Claude's Message Batches API, requests that were processed ahead of the cancellation can still appear in the batch's results, so the output is worth checking, matching each result to its request by `custom_id`. The signal that cancellation has finished is the batch's `processing_status` field, which for a canceled batch ultimately settles on `ended`.